**Q: Honestly, I tend to skip course intros because they're usually just a welcome speech. Does the opening of AI Fluency for Builders have me do anything useful?**

Don't skip this one, because it includes hands-on work. In the two-lesson module "Introduction and AI Fluency framework," which opens the Claude Academy course AI Fluency for Builders, you build a reusable brief that hands AI your values, constraints and context. You also learn to tell the inner loop from the outer loop. A third activity has you map your current work to the 4Ds (Delegation, Description, Discernment and Diligence, the four competencies the module introduces) to find where your biggest opportunity lies.